A paralegal setting up regulatory alerts finds that one agency on her list posts news only on a web page, with nothing to subscribe to in a feed reader. The Regulatory Source Catalog for the reg-feed-watcher skill, part of the regulatory-legal plugin in Anthropic's claude-for-legal repository, addresses this case: some important sources publish no feed, or their RSS has been retired. It names three ways to monitor them. The first is web-page change detection, which the catalog says is not currently built in. The second is forwarding email newsletters, which requires a Gmail/Outlook MCP integration. The third is manual checking through the reg-feed-watcher "manual entry" path. Without a mail integration in place, and with change detection not built in, the paralegal's workable option inside the skill is to check the page herself and use manual entry.